**The report doesn't match the tag you set**

You updated a value through the Claude Admin API, yet the report lists usage under the old value or under none. Timing is the first question: a recent edit may not be reflected yet, so look again later. For an edit that isn't recent, ask whether the usage predates the tag, whether it belongs to any project, and whether the project went through an upgrade. These are the causes to check for the project tags beta.